**My cost calculator prices every prompt cache read at 10% of the input rate. That's right for all Claude models, isn't it?**

No, the ratio depends on the model, so a single constant will misprice several of them. A cache read, the reuse of cached prompt tokens, is billed as a share of the model's base input price in three tiers:

- **2.5%:** Claude Fable 5.2, Claude Mythos 5.2, Claude Fable 5.1, and Claude Mythos 5.1.
- **5%:** Claude Opus 5.6, Claude Opus 5.5, Claude Sonnet 5.6, and Claude Sonnet 5.5.
- **10%:** the other models.

Take Claude Fable 5.2, whose base input price is $8 per million tokens. Your calculator would report $0.80 per million cache-read tokens, four times the real price of $0.20. Look the percentage up by model.